Before a planning meeting, a project manager at a retail company draws up an inventory of what lives in Databricks: analysts' notebooks, the jobs that run them, the timetables those jobs follow and the statements that define the catalog. He has to report which of these an automated move to Oracle's platform could handle.

Oracle's listing for the Oracle AI Data Platform Workbench Databricks Migrator plugin names four kinds of item: notebooks, jobs, schedules and catalog DDL (data definition language, the statements that define catalog objects). These match the four lines of his inventory. According to Oracle, the plugin both plans and executes automated migrations from Databricks to Oracle AI Data Platform (AIDP), so it covers the planning step as well as the move itself. The direction described is Databricks to AIDP.